A front-end designer notices that her in-chat product panel glares white when the chat app is in dark mode. After a quick recolor, the product pictures disappear.

For MCP app widgets (interactive components rendered inline in chat), the build-mcp-app skill in Anthropic's mcp-server-dev plugin says to follow the host theme. Here `app` is the widget's `App` instance from `@modelcontextprotocol/ext-apps`. She reads `app.getHostContext()?.theme` after `connect()` and uses `app.onhostcontextchanged` for live updates.

On the styling side, the skill advises toggling a `.dark` class on `<html>`, keeping colors in CSS custom properties with a `:root.dark {}` override block, and setting `color-scheme`. It also warns about vanishing pictures: `mix-blend-mode: multiply` should be disabled in dark mode because it makes images vanish.